**Where the body of a new file is sent**

A README for a code base, or a test module such as `test_primes.py`, begins as a location and some content. Claude supplies both in one call to the text editor tool of the Claude Messages API. The location is `path`, and the content to write is the string in `file_text`:

```json
{
  "command": "create",
  "path": "README.md",
  "file_text": "# Primes\n\nFunctions for working with prime numbers.\n"
}
```

The `command` for making a new file this way must be `create`, one of four commands of `str_replace_based_edit_tool`.